A cycling club's ride-planning bot is still in development. Now and then Claude requests the weather tool without a `location`, and the developer's workaround is to fill in the club's home city, which is wrong for away rides.

With Claude API tool use, the code can send the problem back instead. It returns a `tool_result` block that states the error and sets `"is_error": true`, and Claude can try the call again with corrections:

```json
{
  "type": "tool_result",
  "tool_use_id": "toolu_01A09q90qw90lq917835lq9",
  "content": "Missing required parameter: location",
  "is_error": true
}
```

An invalid call usually means that Claude lacked enough information to use the tool. During development, the fix is a more detailed `description` in the tool definition: what the tool does, when it should and shouldn't be used, what each parameter means, and any limitations. Adding `"strict": true` makes each completed call match the `input_schema`.